Every list of Claude sessions pulled by a drone-mapping startup's script ends after one page. The loop continues only while `has_more` is true, a check the developer copied from working code for projects and users.

The Compliance API's local and remote session endpoints do not return `has_more`, so the copied check never finds the field. These endpoints page with tokens: each response carries `next_page`, which the client sends back unchanged as the `page` parameter. The walk through the pages is over when `next_page` is `null`.

The other paginated Compliance API endpoints do return `has_more`, whether they use cursors (`after_id` and `before_id`) or page tokens (`page`). The fix is a separate stop condition for session endpoints, with the existing check left in place elsewhere. On the local session endpoints, each walk should also finish within 24 hours.